`claim-chart` is a skill in `litigation-legal`, the Litigation Counsel Plugin of Anthropic's claude-for-legal repository. It produces one of two kinds of chart: a patent claim chart (infringement, invalidity or review) or a civil element chart for any cause of action or defense. The chart maps element by element, every cell is pin-cited, and the skill detects gaps. It ships with a cause-of-action template library, and its charts are drafts for attorney review.